A newly hired operations engineer has been asked to test whether the team's freshly drafted incident playbooks work. He has hundreds of old alert threads and doesn't know which ones make a fair test.

Step one of the replay protocol in Anthropic's On-Call Kit (`eval/replay.md`) is selecting holdouts. A holdout is a resolved incident that the playbooks were not mined from; the kit's setup drafts playbooks from a team's incident history, and the test uses incidents left out of that drafting. The protocol asks for 5–10 of them.

Age cuts both ways. Each holdout should be recent enough that the systems involved still exist, and old enough to be fully resolved. Once he has his set, the engineer lists every holdout, with links, in the results file, `eval/replay-results.md`.